**Statuses 400 and 422 from the Claude API, by language**

A request without a required parameter such as `max_tokens` gets a 400 from the Claude API. In C# it arrives as `AnthropicBadRequestException`, in Java or PHP as `BadRequestException`, and in Python, TypeScript or Ruby as `BadRequestError`. Status 422 has a separate class in each of these Anthropic SDKs: `AnthropicUnprocessableEntityException` for C#, `UnprocessableEntityException` for PHP and Java, and `UnprocessableEntityError` for Ruby, TypeScript and Python.